`build-manifest.mjs` enforces the same rules for `graph_cloud`, the key that names a tenant's national cloud, as the Claude Office add-in applies at load. An unrecognized value is a hard error. Any value other than `global` requires `graph_client_id`, the ID of the tenant's own Entra app; without one, sign-in fails with an opaque AADSTS700016. The key also governs the Entra SSO authority for Word, Excel and PowerPoint, so if it is set it should be included in the `office` manifest too.